The Rate Limits API gives developers two abilities in code: reading their Claude API limits and setting limits for workspaces. Workspace limits are the user-configurable limits that an organization can place on its workspaces, in addition to the service-configured limits that the Claude API enforces at the organization level. For simply viewing current limits without code, the Claude Console has a Rate limits page.